The Cobrowse runbook of the Zoom plugin for Claude supplies copy/paste validation commands for a Zoom Cobrowse integration. Each runs `curl -sS -i` against a path under `$COBROWSE_BASE_URL`:

```bash
curl -sS -i "$COBROWSE_BASE_URL/customer"
curl -sS -i "$COBROWSE_BASE_URL/agent"
curl -sS -i "$COBROWSE_BASE_URL/api/config"
```

The expected result is that the customer and agent pages load and that the config endpoint returns valid JSON flags.